**Create agent** begins the process of running an agent from the console on a self-hosted Claude Managed Agents server.

1. Select **Agents** in the sidebar and click **Create agent**.
2. Select a starting point such as **Blank agent**, enter a name, and click **Create agent**.
3. On the agent's page, click **Start session**, select an environment, and click **Create session**.
4. Send a message from the box at the bottom of the session's page.

The page updates while the agent works.